**One cache mechanism, several ways in**

A cached prefix is the opening part of a prompt that Claude Platform has already processed and can resume from on a later request. How a developer meets this feature, prompt caching, depends on the product.

Requests sent through the Message Batches API can use prompt caching. These requests run asynchronously, possibly at the same time and in no fixed order, so cache hits are provided on a best-effort basis.

Managed Agents take the decision out of the developer's hands, because caching there is always on. Entries have a 5-minute lifetime unless otherwise set, that being the default, and the session's usage reports cache reads and writes. Prompt caching in Managed Agents is in beta on the Claude API, Claude Platform on AWS, and Claude Models on Google Cloud (Anthropic managed).

What the cache holds determines its data handling. On the `/v1/messages` endpoint, prompt caching is eligible for zero data retention (ZDR), with restrictions that apply to Covered Models. Prompts and Claude's outputs are not stored, unless a model's own data retention requirements apply or storage is needed to comply with law or combat misuse. The cache consists of KV (key-value) cache representations and cryptographic hashes. These stay in memory for the cache TTL (time to live, the entry's lifetime) and are promptly deleted once it expires.

Prompt caching is also eligible for HIPAA readiness. The applicable endpoint for that eligibility, as for ZDR, is `/v1/messages`.